# What the Claude desktop app adds

The Claude desktop app installs Claude on a Mac, Windows, or Linux computer, with the Linux version in beta. Much of Claude behaves identically no matter where it is opened: conversations, projects, memory, skills, uploads, voice, and connectors for email, calendar, Slack, and Drive work the same on the web, on a phone, and on the desktop. The desktop app differs in three ways. Claude can be opened from any app with a shortcut, it can work in more apps and websites, and it can read, edit, and save files directly in local folders.

The shortcut opens quick entry, a small Claude window that appears over whatever app is in front. A Mac user double-taps Option, while a Windows or Linux (beta) user presses the shortcut chosen in Settings. The Claude icon in the Mac menu bar or the Windows system tray is another way in, and the Menu bar or System tray setting shows or hides it.

Folder access changes how files move. On the web, a person might upload or drag in each document. In the desktop app, the person adds a folder from the message box and allows Claude to edit the files in it, after which Claude reads what it needs and saves finished work back there. A folder task, such as adding each month's new invoices to one running spreadsheet, can later run on a schedule.

Reach into apps comes from two sources. Connectors link tools such as email, docs, and a CRM, and they are available wherever Claude is used. Extensions are what the desktop app adds on top, for example Apple Notes or Messages on a Mac, and they are added from Extensions in the desktop app.